Shopping assistants built on Claude are classified on Claude Platform according to what they return to end customers. One that returns catalog listings is a non-promptable offering. One that returns Claude's unrestricted replies alongside catalog listings is a promptable offering. Promptable and non-promptable are the platform's two classes for offerings. Listings appear in both versions, so their presence does not decide the result, and the added unrestricted replies are what move the product into the promptable class.